**Copying sheets into a new workbook**

Copying sheets into a new workbook is the fallback for an Excel file that remains too large for Claude for M365. It comes after cleanup with Excel's built-in tools, such as Review, Check Performance, which removes formatting from empty cells. If the workbook is still too big at that point, take just the sheets you need and put copies of them in a new workbook, so that Claude has only what the task requires.